**No `compose-sandbox` after switching to Helm**

*On the quickstart stack for self-hosted Claude Managed Agents, I used the environment `compose-sandbox`. We deployed with the Helm charts, and I expected the same name. Did something break?*

The name depends on how the server was set up. The quickstart stack creates an environment named `compose-sandbox`, while the Helm charts create one named `default`.

A session needs two IDs, one for an agent and one for an environment, so look up the ID that belongs to the name. With the `ant` CLI pointed at your server, this command prints each environment's name and ID:

```bash
ant beta:environments list
```

If you run your own workers, use the environment ID that the admin CLI printed when you set them up.